The IT lead at a mobile game studio wants a group of three reviewers to read the organization's security review page in claude.ai. So far she has been pasting screenshots into chat.

A custom role can replace the screenshots. Custom roles are set up on the Roles settings page, https://claude.ai/admin-settings/roles, under **Organization settings** in claude.ai, and they are assigned to groups on that same page.

On a custom role's **Admin permissions** tab, two rows matter for the Security posture page. **Owner access** is a row of its own. The **Security posture** row, where custom roles have it, offers the settings **Can view** and **Can manage**, which grant access to the page.

For read-only reviewers, she picks **Can view** in the **Security posture** row and assigns the role to their group. Each reviewer's role type on the Members page has to be **Custom** for the access to apply.